**`depth` in `read_page`**

`depth` is a parameter of `read_page`, the browser toolset tool that returns a page's accessibility tree in the Claude Platform's beta Messages API. It sets the maximum depth of the tree that the tool returns. The value is an optional number, which may also be null, with a default of 15 and a minimum of 1.

```json
{ "depth": 4 }
```